# Questions and answers on Zoom RTMS content types and codecs

Zoom RTMS sends audio, video, screen share, transcript and chat data to a client. These answers follow the RTMS data types reference in the `rtms` skill of the Zoom plugin, kept under `partner-built/zoom-plugin` in `anthropics/knowledge-work-plugins`.

**What separates a content type from a payload type?**
`MEDIA_CONTENT_TYPE` names the form of the data, whereas `MEDIA_PAYLOAD_TYPE` names the codec. The content types are `UNDEFINED` (0, the default), `RTP` (1, real-time audio/video), `RAW_AUDIO` (2), `RAW_VIDEO` (3), `FILE_STREAM` (4) and `TEXT` (5).

**Which content type carries chat messages?**
`TEXT`, value 5, serves both chat and transcript.

**Is any audio codec uncompressed?**
One is: `L16`, payload type 1, which is PCM. `G711` (2), `G722` (3) and `OPUS` (4) are all compressed.

**Can `L16` audio be stereo?**
No. In `AUDIO_CHANNEL`, `STEREO` (2) works only with the `OPUS` codec. The default is `MONO` (1).

**When do `JPG` and `PNG` apply?**
`JPG` (5) and `PNG` (6) are for video or screen share when fps is 5 or lower.

**Which payload type suits exactly 5 fps?**
The condition for `JPG` and `PNG` is `fps <= 5`, so 5 fps falls to them. `H264`, payload type 7, is for video or share when `fps > 5`.